Changing an organization's IP allowlist from Rust is a `POST` to `/v1/organizations/ip_allowlist`, while checking it is a `GET` to that same path. The Anthropic Rust SDK represents the result of both requests as `BetaIpAllowlist`. The change is made by `update` with `IpAllowlistUpdateParams`, the check by `retrieve` with `IpAllowlistRetrieveParams`, and the pair is found in the SDK's beta namespace at `client.beta().organization().ip_allowlist()`.

```rust
// update_params: IpAllowlistUpdateParams -> BetaIpAllowlist
client.beta().organization().ip_allowlist().update(update_params).await
```